**`session.status_idle` can repeat a call under async tools**

`session.status_idle` events are not unique per tool call when a Claude Managed Agents (beta) session uses async tools, which let the agent continue while a call is pending. Several of these events can list the same call in `stop_reason.event_ids`. Execute each call a single time, however often its ID appears. A second `user.custom_tool_result` for a call is accepted by the server, but it has no effect.